# Decision Guide: How Wide Should an AWS Federation Rule Be?

With Workload Identity Federation (WIF), an AWS workload exchanges a signed identity token for a Claude API access token. A federation rule's `match` block decides which tokens qualify. Keep it at the narrowest scope that fits the use case. In `subject_prefix`, a trailing `*` turns the value into a prefix match, so most of the decisions concern that character.

**Does the workload use AWS STS web identity tokens under an IAM role?** Pin the whole role ARN: `subject_prefix: "arn:aws:iam::<account>:role/<role-name>"`, with no `*` at the end. Other roles in the account then do not match. By contrast, `arn:aws:iam::123456789012:role/*` covers every IAM role in the account, and any principal able to assume one of those roles can get a federated Anthropic token.

**Do you want a second check in case the prefix is misconfigured?** Pin the account ID. Add a CEL `condition` that matches the `aws_account` field of the token's `https://sts.amazonaws.com/` claim.

**Is the workload an EKS pod with a projected service-account token?** Use the exact `system:serviceaccount:<namespace>:<name>` value, such as `system:serviceaccount:inference:inference-worker`, without a `*`.

**Should a whole Kubernetes namespace share one identity?** Only when every service account in the namespace should map to the same Anthropic service account is `system:serviceaccount:inference:*` appropriate. If even one should not, keep the exact value.

**Do you run production, staging, and development?** Give each environment its own rule. Do not stretch a single prefix to reach all three.